A model comparison catalog generates its reference links with a small script that joins the model name and then the version. For Claude Sonnet 3.7 the script's output doesn't match the address Anthropic lists, and the developer wants the page to lead readers to that model's performance and safety details.

Those details are in the Claude Sonnet 3.7 System Card. System cards are Anthropic's documentation for Claude models, and this one has a URL with the version placed before the model name:

https://www.anthropic.com/claude-3-7-sonnet-system-card

The order is `3-7-sonnet`, whereas the card for Claude Sonnet 4.5 ends in `claude-sonnet-4-5-system-card`, with the name first. The developer should store the Claude Sonnet 3.7 address as an explicit entry in the catalog instead of deriving it from the name-first pattern.